A single cost-per-task number for a project that serves users interactively and also runs a job every night describes neither workload, even when both use the same Claude API key. For that reason each one gets its own cost profile, its own ranked list of levers and its own validations. The `/claude-api cost-optimize` workflow calls these separately measured workloads traffic classes and notes them while setting the audit's scope.